A file that other people edit may already sit in `system` or the opening message of a live Claude conversation whose reasoning is worth keeping. Leaving both untouched preserves the thinking generated since their most recent change, although Claude still reads the old text as an instruction. An earlier change to either one means the requests also need `prefix_mismatch_behavior: "drop_block"`, available only with `adaptive` thinking. This route is closed to secrets, injected text and personal data due for deletion, which must come out. Each update to the file then arrives as an appended `tool_use` / `tool_result` pair.